The `cold-start-interview` skill of the `regulatory-legal` plugin (anthropics/claude-for-legal) migrates configuration from an old location. It applies when a populated CLAUDE.md, one with no `[PLACEHOLDER]` markers, exists at the old cache path but not at the config path:

```
~/.claude/plugins/cache/claude-for-legal/regulatory-legal/*/CLAUDE.md
~/.claude/plugins/config/claude-for-legal/regulatory-legal/CLAUDE.md
```

In that case the skill tells Claude to copy the file from the first path to the second and to tell the user what was migrated.